**How to connect the Claude apps gateway to your identity provider**

The Claude apps gateway signs Claude Code developers in through an OpenID Connect (OIDC) identity provider (IdP). Okta, Microsoft Entra ID, Google Workspace, Keycloak, Dex and PingFederate work, as does any other OIDC-compliant IdP. SAML and LDAP do not.

1. Settle the gateway's hostname first, because the redirect URI has to match it.
2. In the IdP, create an OIDC web application with the redirect URI `https://claude-gateway.<your-domain>/oauth/callback`. Record its `client_id` and `client_secret`.
3. Fill in `gateway.yaml`, using the same host in `public_url`:

```yaml
listen:
  host: 0.0.0.0
  port: 8080
  public_url: https://claude-gateway.internal.example.com

oidc:
  issuer: https://login.example.com
  client_id: 0oa1example2
  client_secret: ${OIDC_CLIENT_SECRET}
  allowed_email_domains: [example.com]
  userinfo_fallback: true
```

The gateway uses `public_url` for the IdP `redirect_uri` and for its discovery document, and the key is required unless `host` is a loopback address. The `issuer` must serve `/.well-known/openid-configuration`. With `allowed_email_domains`, id_tokens from outside your organization are rejected. Setting `userinfo_fallback: true` covers IdPs whose id_token omits email or groups, and it is harmless with other IdPs.

4. Make the origin reachable over `https://` from developer laptops and from whichever browser completes sign-in, because the device-verification page comes from the gateway's own listener. Supply a certificate with `listen.tls` or place a TLS-terminating ingress in front, keeping `listen.public_url` set to the external origin either way. Claude Code's `/login` allows `http://` only when the gateway host is `localhost`, `127.0.0.1` or `::1`.